An agent's `tools` argument in the Anthropic Terraform provider (beta) holds entries that are keyed by type:

```hcl
{ agent_toolset_20260401 = {} }
```

This illustrates a wider rule. Terraform arguments can be shaped differently from Claude API request bodies, so those bodies should not be pasted into a configuration. Each resource's arguments are listed on its Terraform Registry page and under `docs/resources/` in the `anthropics/terraform-provider-anthropic` repository. Working configurations live in the same repository's `examples/` directory.